For a sports scores app that generates match recaps with the Claude API, a backend developer wrote a pacing layer. It keeps a counter and resets it to zero when the clock hits a new minute. A colleague reviewing the pull request asks whether that design mirrors how the API itself decides.

The developer had assumed it did without checking. The Claude API's rate limiting uses a token bucket algorithm. The limits it applies are the ones attached to the organization's usage tier: maximum requests per minute (RPM) and maximum tokens per minute (TPM).

Before merging, the pair should read how the token bucket works at https://platform.claude.com/docs/en/api/rate-limits, which covers limits, tiers and the algorithm in detail. They can then shape the pacing layer around the token bucket and their organization's real RPM and TPM values.